# Troubleshooting: A RAG System Hands Claude the Wrong Chunks

**Symptom.** A retrieval-augmented generation (RAG) pipeline places chunks in Claude's prompt that do not match the user's question. Knowing the pipeline and the math behind it (normalization, cosine similarity, cosine distance) is what lets you work effectively with a vector database and debug unexpected results. Three checks follow from that math.

**Check 1: Is the score a similarity or a distance?** Vector database documentation often refers to cosine distance, defined as:

```
cosine distance = 1 - cosine similarity
```

The two measures run in opposite directions. With cosine distance, values close to 0 mean high similarity and larger values mean less similarity. With cosine similarity, a higher value is the better match. Picking the largest distance as though it were a similarity selects the least similar chunk.

**Check 2: Are you reading the similarity scale correctly?** Cosine similarity ranges from -1 to 1. A value near 1 indicates very similar vectors. A value near 0 indicates perpendicular vectors, meaning unrelated text. A value near -1 indicates completely opposite vectors. A top result whose similarity is close to 0 is therefore unrelated to the query, while a top result whose distance is close to 0 is a strong match.

**Check 3: Was the query embedded like the chunks?** An embedding is the list of numbers an embedding model produces for a text. The user's query must go through the same embedding model that processed the document chunks, and it is normalized (scaled to a magnitude of 1.0) as well. Only then is the vector database asked for the stored embedding closest to the query embedding. Confirm that the query path and the preprocessing path use one model.